**An MCP tool's `description`**

The `description` of an MCP tool is what the model reads to decide when and how to call that tool, according to the mcp-builder skill's Node/TypeScript v2 guide. The guide asks for four things in it: what the tool does, what it returns, when to use a sibling tool instead, and one or two example requests. JSDoc comments are not extracted, so the text has to be written in the `description` field of the tool's registration:

```typescript
description: "Greet someone by name",
```